# Case study: a reseller registers a client company

A platform resells Claude access to other companies and wants each Claude API request attributed to the right client. It signs a new client and registers it with the beta Create User Profile endpoint.

```http
POST /v1/user_profiles
```

```json
{
  "access_type": "passthrough",
  "external_user_details": {
    "onboarded_at": "2026-02-10T09:00:00Z",
    "reference_id": "client-4812"
  }
}
```

The platform sets `access_type` explicitly. Left out, it would default to `application`, which represents an individual end-user of the platform's product. A company that receives resold access calls for `passthrough`.

That choice also fixes the meaning of `onboarded_at`, the time the entity opened its account with the platform. Here it is the moment the company became the platform's customer, whereas an `application` profile would use the end-user's sign-up time. The value is a complete RFC 3339 timestamp and may lie no more than 1 minute in the future.

`reference_id` holds the platform's own reference, in this case the key of the client's database row, within the allowed 1 to 255 characters. Anthropic neither interprets the string nor enforces its uniqueness. Both fields sit in `external_user_details`, an object that the legacy `user-profiles-2026-03-24` and `user-profiles-2026-08-18` beta headers do not accept.

The response is a `BetaUserProfile` with `type` set to `user_profile` and an `id` starting with `uprof_`. It also reports `access_type`, except under the legacy `user-profiles-2026-03-24` header. The platform stores the `id` next to the client's record and sends it on requests made for that client:

```http
anthropic-user-profile-id: uprof_...
```

Messages, Message Batches and token counting requests can all carry this header.